**Worked Example: Classifying One Adverse Event for Severity and Relatedness**

Suppose a hypothetical trial adopted the example text of `FDA-Clinical-Protocol-Template.md`, the NIH/FDA template in the clinical-trial-protocol skill of Anthropic's anthropics/healthcare repository, including its five-category relatedness scale. A participant develops an adverse event (AE) that the protocol-defined grading system does not list, so the fallback severity scale applies.

**Severity.** The event needs no treatment and the participant carries on with daily activities. That matches Mild, which covers events needing minimal or no treatment and causing no interference with daily life. Had it caused some interference with functioning and a low level of inconvenience or concern with therapeutic measures, it would be Moderate. Severe would apply if it interrupted usual daily activity and perhaps required systemic drug therapy or other treatment; such events are usually potentially life-threatening or incapacitating. Even a Severe grade would not settle seriousness, since the template notes that "severe" does not necessarily equate to "serious".

**Relatedness.** The event began within a reasonable time after administration. Concurrent disease and other drugs or chemicals look unlikely as explanations. On dechallenge (withdrawal of the intervention), the response is clinically reasonable. The intervention has not been given again, so no rechallenge information exists. These findings satisfy Probably Related, which does not require rechallenge information.

**Why not Definitely Related?** That category asks for more. The evidence of causation must be clear and other possible contributing factors ruled out, rather than merely unlikely. Besides a plausible time relationship and a clinically plausible dechallenge response, the event cannot be explained by concurrent disease or other drugs or chemicals. It must also be pharmacologically or phenomenologically definitive, with a satisfactory rechallenge procedure if necessary.

The event is classified as Mild and Probably Related.